Logging in through a browser window and then leaving token refresh to happen silently is one way to authenticate Claude Desktop's link to a Denodo MCP Server. The extension opens the browser for the login and takes care of refreshing afterwards, with PKCE used for public clients. This is the OAuth Authorization Code flow as supported by the Denodo MCP Connector.